**Q: Why does the commerce-agents deployment guide show two different Bedrock columns for model ids? Which format do I need?**

AWS Bedrock has two endpoints, according to the deployment guide in Anthropic's commerce-agents repository, and each takes its own kind of id. The format depends on which endpoint you target.

Mantle speaks the Messages API and takes dateless ids with an `anthropic.` prefix, drawn from its own lineup. The Invoke API takes inference-profile ids from your account's catalog. Those are region-prefixed, and older ones are dated and end in `-v1:0`. The guide gives placeholders rather than fixed values:

```
anthropic.<SERVED_MODEL>   # Mantle
<INFERENCE_PROFILE_ID>     # Invoke API
```

Fill them in for `model` and `memory_model` after confirming against your catalog.